**Q: My code reads `directory_connector.name` for every connector and crashes on some. Isn't that object always present?**

No. In a response from the Claude API's List Connectors endpoint (`GET /v1/organizations/connectors`), `directory_connector` describes the directory listing that the connector was added from, and it is null for a custom connector, meaning one added by URL. When present, its `type` is `directory_connector` and it has the fields `id`, `description`, `directory_url`, `name` and `url`:

```json
"directory_connector": {
  "id": "id",
  "description": "description",
  "directory_url": "directory_url",
  "name": "name",
  "type": "directory_connector",
  "url": "url"
}
```

Add a null check. The connector's `installation_source` is `directory` when it came from a listing and `custom` otherwise. The Connectors API is in beta and is available only to Claude Enterprise organizations without HIPAA readiness enabled.